# Code review: `null` handling in a Claude API telemetry destination update

A pull request adds a cleanup step for a telemetry destination, an OTLP/HTTP endpoint that receives OpenTelemetry spans from the Claude API. The author wants to clear the name, drop the header `x-old-token` and clear `max_content_bytes`, leaving everything else alone. This body goes to `POST /v1/organizations/telemetry_destinations/{destination_id}`:

```json
{
  "display_name": null,
  "headers": null,
  "state": null,
  "workspaces": null,
  "traces": null
}
```

**`display_name`: correct.** The field takes a human-readable name of 1 to 255 characters, and `null` clears it.

**`headers`: must change.** The field can't be `null`, although a value inside it can. The API merges the map by name, ignoring case. A `null` value removes that header, a string sets or replaces it, and unlisted headers stay as they are. Setting a value would also require `endpoint_url` in the request, where the current URL is accepted.

**`state` and `workspaces`: delete them.** Neither accepts `null`. Omitting a field is how to keep its stored value. The one exception concerns registered headers, which a hostname or port change removes. The body needs at least one of `display_name`, `endpoint_url`, `headers`, `state`, `traces` and `workspaces`.

**`traces`: valid but too broad.** Sending `null` here returns every traces setting to its create default. An object changes only the settings it names. Inside it, `endpoint_url`, `content_mode` and `max_content_bytes` accept `null`.

The revised body:

```json
{
  "display_name": null,
  "headers": {"x-old-token": null},
  "traces": {"max_content_bytes": null}
}
```